# Briefing for Administrators: Claude Code Mods That Guard Organization Settings

Claude Code ships seven mods, which are plugins whose behaviour lives in a hooks module that hooks the engine's events. Three of them deal with what an organization has configured.

**`sec-default`.** This mod keeps an organization's classic hooks, prompt content, managed settings, tool policy, permission rules and pinned environment out of reach of the plugins a person installs. It also stops those plugins from running the model's call before that call is allowed. It is seated outermost on a machine with managed settings or a managed-mcp.json, for a Team or Enterprise organization, or wherever the HIPAA mod is on, in which case it sits right behind that mod. The seating holds from then on for the session, unless managed `prependPlugins` says otherwise.

**`hipaa-default`.** For an organization under HIPAA, this mod is seated first of all, unless managed `enabledPlugins` turns it off. Without a prompt, it refuses a plugin's or a settings hook's own call to an MCP or connector tool that an administrator blocked, or to any tool, file or process where a managed deny rule covers the call. A plugin or hook that is the organization's is exempt.

**`agents-md`.** This built-in mod handles `AGENTS.md` as project instructions through one option. The value `managed-only` drops the project's and the person's instruction files and keeps the organization's. The default, `claude-md-or-agents-md`, loads `AGENTS.md` where the project has no `CLAUDE.md` of its own; `claude-md-and-agents-md` loads it beside `CLAUDE.md`; and `claude-md` uses `CLAUDE.md` alone, as the engine reads it. A loaded `AGENTS.md` is placed and framed exactly as the engine places `CLAUDE.md`, and nested ones come in on a `Read`.